**Q: Two quick lookups: the MCP proposal about clients installing local servers safely, and the one that puts SDKs into tiers. Numbers and status?**

The first is SEP-1024, "MCP Client Security Requirements for Local Server Installation", created on 2025-07-22. The second is SEP-1730, "SDKs Tiering System", created on 2025-10-29. Both are Specification Enhancement Proposals (SEPs), the primary way major changes to the Model Context Protocol (MCP) are proposed. They share the type Standards Track and the status Final, meaning each was finalized with its reference implementation complete. On the MCP docs site, the client security proposal is at `/seps/1024` and the SDK tiering proposal is at `/seps/1730`.